**Telling the model something changed without touching `system`**

Midway through a task, a coding agent on Claude Fable 5.2 enters plan mode. Later it gains a tool that it reaches through a single generic dispatcher, with the callable names listed in the prompt. Rewriting `system` for either event is an edit, and preserved thinking on the Claude API ties earlier `thinking` blocks to that prompt. Both events have the same append-only form: a new appended message, carrying the mode's instructions in the first case and an announcement such as "You can now call X" in the second.